**Q: Do I have to go to some separate tool to get Claude to make a slide deck or a document?**

No. On September 16, 2026, Anthropic announced a beta feature that lets you ask Claude for a design, a deck, or a document in any conversation. The Artifacts tab is a second starting point for the same requests. Once Claude has produced the piece, there are two ways to change it: ask Claude to make the edits, or edit it directly yourself. The Design, Slides, and Docs templates tied to this release are in beta on paid plans, so what you can use depends on your plan.